**Our proxy cuts off compressed model responses. I was planning to switch compression off everywhere, self-hosted runners included. Fine?**

Not everywhere. Claude Code 2.1.331 added the environment variable `CLAUDE_CODE_DISABLE_RESPONSE_COMPRESSION` for your exact problem: it makes Claude Code ask for uncompressed model responses when it sits behind a proxy that truncates compressed ones.

Anthropic's changelog for that release attaches a warning, though. The variable is "not advised yet for self-hosted runners or Remote Control." Use it for the other sessions behind the proxy, and leave it off for self-hosted runners and Remote Control while that advice stands.